**Client session cleanup in the MCP Python SDK**

The client session in the MCP Python SDK is the connection between an application and a Model Context Protocol (MCP) server. It requires resource cleanup once the application is done with it. The example project in the Claude Academy course on Claude with Google Cloud's Vertex AI deals with this requirement by wrapping the session in a custom MCP client class. That class takes care of connection management and cleanup automatically.